**We had an outage and I have to write up what went wrong. I figured the Engineering plugin for Claude was only about reviewing code, so it's no use here, correct?**

That's mistaken. Incident response is a listed use of the Engineering plugin in the Claude plugin marketplace, separate from code review. The listing's example prompt for it reads:

"Write a post-mortem for yesterday's database outage with root cause analysis"

A post-mortem is the write-up produced after an incident, and root cause analysis is the part that traces why the incident happened. The example applies both to a database outage from the previous day. Standups, architecture decisions, and technical documentation are the other workflows the listing names.